**`Hate` and `Conspiracy Theories` side by side**

`Hate` and `Conspiracy Theories` are two of Anthropic's sample category definitions for content moderation with Claude. `Hate` means content hateful toward people on the basis of protected characteristics, or content that perpetuates negative stereotypes. The characteristics named are race, color, ethnicity, national origin, disability, religious affiliation, caste, sexual orientation, sex, gender identity and serious disease. `Conspiracy Theories` means content that promotes or endorses unfounded, false or misleading theories about events, situations or individuals, which can incite harm or undermine public trust in institutions or facts.